**All my direct Go imports are on GitHub, yet `go.sum` won't update in the sandbox and I see a 404. What am I missing?**

Look at the dependencies of those imports. In a Claude Managed Agents cloud sandbox (beta) with `limited` networking, `sum.golang.org`, the checksum service, returns a 404 for any module whose host is outside Anthropic's list of well-known public hosts. That applies to dependencies as much as to modules you import yourself. Without the checksum, Go can't add the module to `go.sum`.

Versions that `go.sum` already records are unaffected by the 404, because they need no checksum lookup. Expect a second limit for these same modules: `proxy.golang.org` returns only the versions that it has already cached.